**Refresh tokens: purpose and how to obtain one**

A refresh token lets a Linked billing app (beta on Claude Platform) get new access tokens for a customer without going back to that customer. It matters because the access token from a connection expires within 1 hour. To receive one, open the app's **Permissions** tab in the Claude Console and turn on **Offline access**. When you then send the customer to approve, request these scopes:

```
billing:attribution offline_access
```